**`anthropic-user-profile-id`: two tests the value must pass**

`anthropic-user-profile-id` is the request header that identifies a customer's user profile in Claude Platform linked billing (beta), where a customer's Claude organization pays for requests that your app sends. Its value fails if it is malformed, and it also fails if it isn't one of your own organization's user profiles. In both cases the Claude API responds with `400 invalid_request_error` and supplies no error code. The fix is the same for both: put the customer's user profile ID in the header.